**How do I get our Terraform plugin suggested to people doing Terraform work?**

Put a `relevance` object in the plugin's entry in `marketplace.json`. This one makes Claude Code suggest the plugin when Claude reads a `.tf` file or runs `terraform`:

```json
{
  "name": "terraform-helpers",
  "source": "./plugins/terraform-helpers",
  "description": "Your organization's Terraform conventions and helpers",
  "relevance": {
    "topic": "Terraform",
    "signals": {
      "cli": ["terraform"],
      "filesRead": ["**/*.tf"]
    }
  }
}
```

The `cli` signal lists command names from shell commands Claude has run, and `filesRead` lists glob patterns for files Claude has read. `topic` supplies the phrase shown in the spinner tip. Users in the terminal only get the suggestion after an administrator allowlists your marketplace in managed settings.